**Exercise: find the mistake in each applicant's plan**

Five organizations are preparing to apply for Enterprise Frontier Safeguards (EFS, in beta) in Anthropic's Verification Portal. Each plan contains one error.

*1. A retailer lists its revenue from an internal spreadsheet.*
The finance figure must be publicly available and come with its source. Revenue, valuation, funding raised or number of employees all qualify, and at least one is required. The retailer's legal team adds the legal name, addresses, registration country, number and date, and the majority owner with any ownership record. Its product team reports whether outsiders use a Claude-based product and can prompt the model, with a link and short description.

*2. A private university leaves out the finance figure.*
Only the registration number can be dropped by a private university. It also has to add an accreditation ID.

*3. A public university supplies just its accreditation ID as extra evidence.*
A government web page that names the university is missing. In return, a public university may skip the finance figure, majority owner and registration number.

*4. A government-owned fund omits its registration details.*
A public body such as an agency can skip registration details, the finance figure and the majority owner when it gives a government web page that names it. A separate legal entity, or a government-owned or controlled lab, enterprise or fund, still provides registration details.

*5. A government agency begins a business check as soon as the portal requests it.*
The agency should first ask its account team or contact Anthropic support.